Code Review, the Claude Code service that reviews pull requests, changes certain characters in a skill's `SKILL.md` when that file is included in the root `REVIEW.md` with an `@` line. Backticks become ˋ, square brackets become parentheses, a pipe becomes ¦, and a space appears after the `<` of `List<String>` and after the `@` of a mention. Code samples in the skill therefore reach the review like this:

```text
In SKILL.md:       Use `items[0]`, never `List<String>`.
The review reads:  Use ˋitems(0)ˋ, never ˋList< String>ˋ.

In SKILL.md:       Run `ps | grep api` and ask @alice.
The review reads:  Run ˋps ¦ grep apiˋ and ask @ alice.
```